A logistics company runs its shipment-tracking agents on self-hosted Claude Managed Agents. After a bad upgrade, the operator has loaded a backup into a second PostgreSQL database whose name ends in `_restored`. Her first idea is to edit every connection string so that it points at this copy.

That editing is unnecessary. The restore procedure for self-hosted Claude Managed Agents swaps the databases by name. The current database is renamed with `_upgraded` added, and the restored database then takes the name that the current one had. Because the name in the connection settings now belongs to the restored data, those settings keep working unchanged.

The swap deletes nothing. The database that the upgraded release used stays on disk under its `_upgraded` name until you delete it, which is why a restore needs disk space for two databases.